# How to open gitlab.com issues from a Claude Code session

If your repository's git remote is on gitlab.com, you can jump from Claude's reply to an issue with a click. Claude Code calls these issue reference links, and they appear in interactive sessions.

**1. Use a terminal that supports hyperlinks.** When Claude mentions an issue as `owner/repo#123`, the mention is clickable as long as the terminal has hyperlink support.

**2. Override detection if you need to.** Claude Code may fail to detect hyperlink support in your terminal. In that case, set `FORCE_HYPERLINK` to choose the behavior:

| Setting | Effect on issue references |
| :- | :- |
| `FORCE_HYPERLINK=1` | Links are turned on |
| `FORCE_HYPERLINK=0` | References are kept as plain text |

**3. Click a two-part reference.** For a gitlab.com remote, Claude Code sends `owner/repo#123` to this address:

```
https://gitlab.com/owner/repo/-/issues/123
```

A mention of `acme/billing#9`, for instance, opens `https://gitlab.com/acme/billing/-/issues/9`.

**4. Expect plain text for projects in subgroups.** A GitLab project can sit at a nested path, which gives a reference such as `group/subgroup/project#123`. That reference has three path parts before the `#`. Claude Code links only the two-part `owner/repo#123` form, so the nested one is not clickable. To reach such an issue, open it in GitLab yourself using the path and number that Claude gave.